`computer_toolset_20260801` is the computer tool type to declare for Claude Opus 5.5, Claude Opus 5.6 and Claude Sonnet 5.6. It needs no beta header, no `name` and no display size:

```json
{"tools": [{"type": "computer_toolset_20260801"}]}
```

It replaces `computer_20251124`. On the Claude API, Claude Opus 5.5 answers that earlier type with 400 `'claude-opus-5-5' does not support tool types: computer_20251124.`, then `Did you mean one of` and the accepted types. For Claude Opus 5.6 and Claude Sonnet 5.6 the 400 also applies on Amazon Bedrock.